**Are memory stores handled like files and repos in a Claude Managed Agents session? My helper function treats all attachments the same way.**

At creation, yes. The optional `resources` array on session creation accepts three kinds of resource: files, GitHub repos and memory stores. All of them are attached at startup to the container, the isolated compute instance where the agent's tools execute.

They differ after the session exists. Memory stores are the exception to later additions: they are session-create-only, and `resources.add()` cannot attach them. If your helper creates the session first and then loops over attachments calling `resources.add()`, it will not work for memory stores. Change it so that any memory store goes into the `resources` array of the create request.